A bookkeeper wants an alert for unread invoices that come with a file attached. The developer helping her guesses at property names such as "sender" and "attachments" and needs to know what data an incoming message really carries.

In the email-agent demo from Anthropic's claude-agent-sdk-demos repository, the alert is a listener, an event-driven TypeScript script whose handler receives an `Email` object when new mail arrives. Its type has six string fields, two booleans and an optional list of labels:

```typescript
export interface Email {
  messageId: string;
  from: string;
  to: string;
  subject: string;
  body: string;
  date: string;
  isRead: boolean;
  hasAttachments: boolean;
  labels?: string[];
}
```

Note that `date` is a string, and `labels` may be absent. The invoice check uses the real names:

```typescript
if (email.isRead || !email.hasAttachments) return;
if (!email.subject.toLowerCase().includes("invoice")) return;
await context.notify(`Invoice from ${email.from}`);
```